`tinydot-content` is one of two skills included in the Tinydot plugin for Claude. It is meant for work with tinydot sites, pages, markdown content, wikilinks, embeds, frontmatter or site customization. Any task that involves editing or publishing tinydot content activates the skill.